A URL written in the text of a user message may or may not be fetchable by the web_fetch tool of a Managed Agents agent on Amazon Bedrock. Such URLs are allowed if the governing setting is null, meaning that it was not set. In the Anthropic Terraform provider, the `anthropic_beta_bedrock_agent` data source reports this setting, read-only, as `tools.agent_toolset_20260401.configs.web_fetch.url_sources.user_input`.